**Claude's add-ins and the blocked label list**

Claude's add-ins for Word, Excel, PowerPoint, and Outlook use an organization's list of blocked Microsoft Purview sensitivity labels as part of sensitivity label blocking, an Enterprise public beta that Anthropic announced on November 18, 2026. The feature is meant to keep Claude from reading labeled Microsoft 365 files and email. Anthropic warns that if an add-in can't load the organization's list, Claude may read blocked content until the list loads.